Fetching and listing retained data, including earlier object versions, on a customer-held Enterprise Frontier Safeguards (EFS) S3 bucket is confined to six prefixes for one of Anthropic's roles: `slab/`, `media/` and `slab-manifest/`, plus each of them under `safeguards-data/`. There the role can use `s3:GetObject`, `s3:GetObjectVersion`, `s3:ListBucket` and `s3:ListBucketVersions`. To open the encrypted objects it has `kms:Decrypt` on the bucket's key, valid only when the call passes through Amazon S3. The CloudFormation template names this role `anthropic-efs-${RoleDigest}-read`, with RoleDigest standing for the stack's 20-character value.